Rosa runs a small catering company and also handles her family's paperwork. A venue has sent her an agreement, and she wants help understanding it, with the option of speaking to a lawyer afterward if something looks wrong. She would rather not use one tool for reading and then hunt separately for a professional.

The LegalZoom plugin, listed in the Claude plugin marketplace, covers both needs. Its listing describes it as AI-powered legal assistance for business and personal needs, and it combines contract review with attorney consultation. Rosa can have the agreement analyzed with the `/review-contract` command, then reach a LegalZoom attorney through the attorney-assist skill, which requires a LegalZoom Business Attorney Plan. The AI-generated analysis carries disclaimers that it does not constitute legal advice.